A department head, Lena, reports that her biology team now produces worksheets with AI in half the time. Students still complain that the slides, study guides and tests seem to come from three different courses.

Lena is measuring speed alone. Claude Academy's AI Fluency for Educators course acknowledges in Lesson 4 that building materials with AI saves time, but it holds that the real transformation is in quality. It describes quality as materials that build coherently, align with objectives, and embody the educator's pedagogical vision. One of the lesson's key takeaways is to focus on coherence and quality, not just efficiency. Lena's team can borrow the lesson's two reflection questions when reviewing their work: how did having established context affect the quality of the materials generated, and how did the materials build on and reference each other?